**Our MCP tunnel on Claude Platform ran fine for months, nobody changed anything, and now the proxy says `tls handshake failed`. What could break by itself?**

Look at the expiry date on the proxy's server certificate. In MCP tunnels on Claude Platform (research preview), that log entry means Anthropic rejected the proxy's certificate during inner TLS, the TLS session from Anthropic to your proxy. An expired server certificate is one of the things to rule out, and expiry needs no config change to happen. If the certificate is still valid, two checks remain: its Subject Alternative Name should match `*.<tunnel-domain>`, and the CA that signed it should be registered with Anthropic for this tunnel.